"Did my request change?" and "Did the cache hit?" are the two questions behind any prompt cache miss on the Claude Messages API, and each has its own field in the response. Whether the cache hit shows up in `usage.cache_read_input_tokens`. Whether the request differs from the previous one shows up in `diagnostics`, which is the output of the cache diagnostics feature. Putting the answers together points to where to look: for example, at an altered system prompt, or at a cache entry that was no longer there to read.